The Claude desktop app is how local folders and applications stay available in unified Claude, the Claude Enterprise experience that joins chat and Cowork. Access depends on the organization: Claude can work with files on a user's computer through the desktop app only if the user's organization allows it.